Recommending a starter pack of legal skills requires knowing something about the lawyer, so five things are asked. The first three are the area of practice, the industry and the size of the team. Next comes the most frequent task, which might be brief writing, deal support, launch reviews, compliance or contract review. Last is how comfortable the user is with tooling. Together these are the five profile questions of the cold-start interview in the Legal Builder Hub plugin, found in anthropics/claude-for-legal.